**Stopping a Claude dream early: what to expect**

Someone who stops a dream with a cancel request, before the job has either finished or hit an error, should expect two things in the Claude Dreams API (beta). First, whatever the dream already wrote while reorganizing the memory store stays in the output memory store, provided `outputs` references one. Second, the `usage` token counts may not be settled yet and can still move afterward. A dream stopped in this way reports the status `canceled`.